`commandId` in Anthropic Sandbox Runtime (srt) is the per-invocation identifier under which a per-command network allow list is registered. The proxy works out which invocation a connection belongs to from the proxy username, and the client inside the sandbox is the one that presents that username. Nothing other than the id ties a connection to its list, so the id must be unguessable: at least 128 bits of randomness, and never a counter, a timestamp or a value derived from the command.

```typescript
import { randomBytes } from 'node:crypto'

const commandId = randomBytes(16).toString('base64url')
```